An engineering manager finished the GitHub screen while bringing Claude into the company's Slack, and she assumed the code was now within reach. A developer then asked Claude about the billing repository in a channel, and no repository had been made available.

The Connect GitHub step in Claude Tag setup only installs the Claude GitHub App. It grants no repositories. Claude Tag, which is Claude working in Slack channels on Team and Enterprise plans, gets repositories afterward on its admin page, at claude.ai's Organization settings › Products › Claude Tag.

There, a grant can be made for all of Slack, for a workspace, or for a single channel. If only the billing team works on that code, granting the repository to their channel fits. After the change, test from a new top-level thread rather than the old one.